Anthropic's example Python loop, based on the docs tutorial "Build an async tool loop", never makes Claude wait on a first answer from an ordinary tool on the Claude Messages API. A call to the slow `run_tests` tool starts the tests and is answered at once with a `tool_result` whose `status` is `"running"`. A call to a quick tool is answered at once with its final result, even while tests are in progress. Any late results that are ready are placed in the same message as these answers.